Porting a lunch-menu checker for a school caterer from Python to TypeScript, a developer copies `tool_runner` across unchanged and cannot find that method on the TypeScript client. The checker has Claude read suppliers' webpages through the SDK browser toolset (beta), and the developer wants the SDK to keep handling the back-and-forth of tool calls.

That job belongs to the tool runner, which can run the agentic loop for an agent built on the browser or computer toolset. The spelling depends on the language. Anthropic's Python SDK creates it with `client.beta.messages.tool_runner(...)`, taking keyword arguments. The TypeScript SDK uses `client.beta.messages.toolRunner({...})`, taking one object. Below, `browser` is the driver instance, the object that operates the browser:

```typescript
const runner = client.beta.messages.toolRunner({
  model: "claude-opus-5-6",
  max_tokens: 1024,
  tools: [browser],
  messages: [{ role: "user", content: "Open example.com and tell me its heading." }]
});
```